**`content` and `structuredContent` in TypeScript MCP tool results**

`content` and `structuredContent` are the two fields that each tool handler returns in the example weather server written with the TypeScript SDK for the Model Context Protocol (MCP). The `content` field carries text that the model reads. The `structuredContent` field carries the same data as JSON matching the output schema that the tool declared, and applications can use it directly. The `get_forecast` tool ends like this, where `forecast` is the data object and `text` is its formatted version:

```typescript
return { content: [{ type: "text", text }], structuredContent: forecast };
```